An IT administrator at a company on an Enterprise plan hears two things from developers: Claude Code sometimes seemed slow to launch, and they want to know how often skills from claude.ai are checked for updates while nobody is working.

Claude Code 2.1.293 touched both. For Team and Enterprise organizations, it improved startup by fetching policy and managed settings earlier, and by retrying a stalled request after 3 seconds. Separately, it changed claude.ai skill syncing to check for changes about every 40 minutes, instead of every 10, while no session is in use. The 40-minute figure is approximate and carries that condition: it describes the idle state, with no session in use. The administrator can tell developers that idle checks became less frequent in 2.1.293, while the fetch of organization settings moved earlier in startup.